**Q: Quickest way to get Claude Code to study my repo and plan a change without touching my files?**

Use Plan Mode. Claude Code's recommended workflow is Explore, Plan, Code, and Commit, and Plan Mode is the fastest way to cover the first two of those steps. While it is on, Claude can't edit files. It still investigates actively: it reads files and runs shell commands to collect information about how it will tackle the implementation. Keep in mind that file edits are what's blocked, and shell commands do still run as part of the exploration.